Players of a board-game companion app read rule explanations on their phones in the middle of a turn. After the developer switched the model from Claude Fable 5 to Claude Fable 5.1, a few reviews complained about "walls of text", although nobody said the wording was clichéd or hard to decode.

Both observations match how the newer model writes. Claude Fable 5.1 uses few stock phrases and little unexplained jargon. In some cases, though, its prose is denser than that of Claude Fable 5: sentences run longer and paragraph breaks are fewer. The density doesn't appear in every reply.

Prompting addresses it. An instruction that defines mannered prose, meaning metaphor and flourish used in place of direct statement, helps when added to a user message (preferred) or to the system prompt. The one-line version, "Please remove all mannered prose.", also tends to work.